A knitting-pattern marketplace has an agent check stitch counts across its whole catalogue, and the developer needs one place to decide what the admin page says afterwards.

For a dynamic workflow run in Claude Managed Agents (beta), that place is the `workflow_run.status_ended` event, and the first thing to branch on is `result.type`:

```python
# Python; event is parsed JSON
kind = event["result"]["type"]
if kind == "completed":
    label = "Finished"
elif kind == "stopped":
    label = "Stopped"
elif kind == "error":
    label = "Could not finish"
else:
    label = "Ended"
```

`completed` means the workflow finished, which is no evidence that the patterns passed. `stopped` means the agent stopped the run or the session was archived, and the event doesn't say which. `error` means the run couldn't finish. The last branch matters because the set of values can grow; an unknown one is a run that ended some other way.